An Architecture Decision Record (ADR) documents an important decision for future reference. The stakeholder-update skill in Anthropic's product-management plugin gives it a decision title and five sections, in this format:

```
# [Decision Title]

## Status
[Proposed / Accepted / Deprecated / Superseded by ADR-XXX]

## Context
What is the situation that requires a decision? What forces are at play?

## Decision
What did we decide? State the decision clearly and directly.

## Consequences
What are the implications of this decision?
- Positive consequences
- Negative consequences or tradeoffs accepted
- What this enables or prevents in the future

## Alternatives Considered
What other options were evaluated?
For each: what was it, why was it rejected?
```

Status takes one of the four values shown in brackets.